The merger-model skill in Anthropic's anthropics/financial-services repository warns against forgetting two financing effects of an acquisition: the foregone interest income on cash used, and the new interest expense on debt raised. It adds a rule on taxes, saying that the tax rate applied to synergies and to interest adjustments should match the acquirer's marginal rate.